**Two different edits, one report**

Take two Claude Fable 5.1 conversations on the Claude API. In the first, a tool's description was rewritten between turns. In the second, a property was added to a tool's `input_schema`. Both edits fail the prefix check of preserved thinking, which requires the content before a replayed `thinking` block to be unchanged, and the pattern in the two reports is identical. Nothing in that word separates a prose edit from a schema edit: each is a `prefix_binding_mismatch` with `pattern=tool_schema_changed`.